A network administrator at a facilities company in Lisbon keeps a list of the outside addresses that each tool in the office reaches. A colleague has asked to use Chameleon Control, a read-only plugin for Claude that answers questions about buildings, apartments and controllers managed in Chameleon Admin, and the administrator needs to know which host to write down.

The relevant part of the plugin is its connector, which carries the same name, Chameleon Control. It connects to this address:

```
ai.chameleon-smarthome.com
```

That is the host for her list. The connector ships inside the plugin along with the `control` skill and the `/project-health` command. The plugin is meant for Chameleon customers in the European Union.